An editor at a small publisher supervises an agent that restructures manuscripts. She wants to know its plan before it touches files and see a brief summary afterward. The developer finds that the system prompt, written for an earlier batch job, includes "hold all findings for the final response."

On Claude Sonnet 5.5, prompting handles this in two steps. First delete that line and any other instruction that holds updates back. Then name the moments when updates are wanted in the system prompt, for example:

```text
Before your first tool call, write a line on what you are about to do. End with a short recap.
```

Claude Sonnet 5.5 follows instructions of this kind. Updates at set points help most in human-in-the-loop work, where a person such as this editor oversees the agent while it runs.